**Q: To save space, my agent strips blank blocks out of assistant turns before sending tool results. Any problem with that on Claude Fable 5.2? Some of these sessions started on Claude Opus 4.8.**

Yes, stop stripping them. In a Claude Fable 5.2 tool-use loop, send the `thinking` blocks back to the Messages API unchanged along with the tool results, and that includes the empty ones. Exempt blocks whose `type` is `thinking` from your cleanup step. For the older sessions, Claude Fable 5.2 reads the thinking blocks from earlier Claude Opus 4.8 turns, so a conversation that moves onto `claude-fable-5-2` keeps that reasoning when those blocks are in the history you send.